**Surely an API key can only remove the Claude Tag block rules that it created itself? Ours were set up by another admin.**

Authorship doesn't protect them. An Enterprise Admin API key that has the `write:claude_tag` scope can delete any block entry that isn't read-only, no matter who added it. The same key can also allow hosts. Both actions can expand what Claude reaches on the network, so keep the group of people holding such a key small.

Block entries are the domain entries in a Claude Tag Bundle that refuse Claude's requests to a host. The exception is read-only entries, which the API can neither update nor delete. Reading entries uses a separate scope, `read:claude_tag`. The Claude Tag API is a beta for Claude Enterprise organizations only.